**Text ahead of a result can break a threaded request**

Appending a finished async result after the user's new question looks natural, but on a Claude Messages API message thread it can fail. A late result, the output delivered after a call's first result, must sit in the first message of the continue request and come before that message's text. Running results are simply sent as new messages. A misplaced late result may produce a 404 error or the error known as `unexpected tool_use_id`.